**Where Box content goes when Claude Desktop reads it**

An admin asking who receives Box content in a third-party inference deployment of Claude Desktop has two paths to trace. Text that Claude reads from Box joins the conversation, and that conversation goes to the inference provider the organization uses. The traffic between the user's device and Box is direct, and Anthropic's infrastructure carries no Box data and no tokens. This is how data moves with the Box connector, which uses Box's remote MCP server at `https://mcp.box.com`.